**Q: Full command for a Claude Code self-hosted runner with 30-minute idle release and a 4-hour maximum hold?**

```bash
claude self-hosted-runner \
  --environment-secret-file /etc/claude/environment-secret \
  --base-dir '<writable-dir>' \
  --release-idle-session-min 30 \
  --hold-idle-file /var/lib/claude-hold/hold-idle \
  --max-hold-min 240
```

Substitute your own directory for `<writable-dir>`. This releases idle sessions after 30 minutes. A session held for processes it left running, which happens while the host keeps touching the hold file, is released at most 4 hours after it went idle.

Keep `--max-hold-min`, the cap on a hold, above `--release-idle-session-min`, or nothing is held. Holds require Claude Code v2.1.311 or later and a non-root runner. Self-hosted environments are in public beta on Team and Enterprise plans.